**How do I wipe a Slack channel's custom Claude instructions and model but leave everything else alone?**

Send `null` for what you want cleared and omit the rest. In the Claude Tag API (beta, Claude Enterprise organizations only), an Update Slack Channel request like this does it:

```json
{"settings": {"model": null, "instructions": null}}
```

A setting sent as `null` is cleared, so the channel inherits it again. A setting left out of the `settings` object, such as `enabled` here, keeps its current value. Blank text is a second way to clear `instructions`. The same logic holds for workspaces. Two cases have their own rules for `null`: the reply mode (`reply_mode`) and a restricted pool.